Owen, a museum volunteer, has spent two evenings drafting one enormous prompt for an interactive timeline. He fears that anything he leaves out can't be added later without Claude forgetting the warm palette and serif headings he cares about.

That worry shouldn't hold him back. Claude maintains design decisions and technical context across extended conversations. By the tenth iteration it still remembers the original aesthetic requirements, the technical constraints and every refinement made along the way, so long sessions build on themselves instead of drifting.

Owen can send a reasonable first brief, look at what Claude builds, and keep refining in the same conversation: adjust spacing in one message, add a filter in the next, expand the content after that. Planning a sustained building session replaces trying to specify everything upfront.